A guide to working with Sentry from the command line, by way of Sentry's command-line interface (CLI), is available as a skill in the Claude marketplace. The skill is called `sentry-cli`, and it comes as part of the plugin named Sentry CLI. It is the only skill that the Sentry CLI plugin lists among its contents.